Deleting the app, reinstalling it and signing in again is what admins ask employees to do after one particular fix for Claude for Intune, Anthropic's managed iOS app for Enterprise organizations using Microsoft Intune. The symptom is being signed out immediately after sign-in. Usually no app-protection policy covers the employee, but less often the organization's Entra tenant has not approved the app's permission. An employee's own "Continue with Microsoft" sign-in can't supply that approval. The fix that precedes the reinstall is granting Microsoft Entra admin consent.